**Meaning of the `organization_not_eligible` code**

`organization_not_eligible` signals that customer-owned storage isn't available to your organization. Customer-owned storage is the Enterprise Frontier Safeguards (EFS, beta) feature that keeps a workspace's Sealed Safety Data in a bucket in your own cloud account. The code arrives as the value of `error.details.error_code` in the response body when the Claude Admin API refuses a request to register a bucket. It describes the organization's standing rather than any of the bucket details that were submitted.